A deployment plan at a dance-school management startup lists four tasks: rebuild the containers, push them to the company registry, deploy, and sort out cluster credentials for the registry afterward. The deployment is an MCP tunnel in Claude Enterprise on Helm, and the rebuilt images carry the certificate authority (CA) of a forward proxy that intercepts TLS.

The last two tasks are in the wrong order. When a Helm install of the tunnel uses images built for a forward proxy, it needs a pull Secret, the Kubernetes Secret used for pulling images from the company's registry. The team lists that Secret under `imagePullSecrets` in `values.yaml` and creates it before deploying.

The corrected plan sets `repository` and `digest` under `gateway.image` or `tunnel.client.image` for each rebuilt image, lists and creates the pull Secret, checks the rendered chart for the new digests, and then deploys.